Claude's current tokenizer, which arrived with Claude Opus 4.7, fits fewer words into the same number of tokens than earlier models did. On it, 1M tokens corresponds to roughly 555k words, or 2.5M Unicode characters. On models before Claude Opus 4.7, 1M tokens fit about 750k words. Both figures are approximations, and the older one should not be applied to the current tokenizer.